Say your application wants output to finish at the word END or STOP and needs to know afterward which one appeared. With the Python SDK for the Claude Messages API, list both words in the request, confirm the stop reason, and read the matched word from the response:

```python
response = client.messages.create(
    model="claude-opus-5-6",
    max_tokens=1024,
    stop_sequences=["END", "STOP"],
    messages=messages,
)

if response.stop_reason == "stop_sequence":
    matched = response.stop_sequence
```

The plural `stop_sequences` is the request parameter, while the singular `stop_sequence` is both the `stop_reason` value and the response field holding the match.